After typing the command to test her recipe-lookup MCP server, written with the Python MCP SDK, Marta is left looking at her terminal and wondering where the testing screen is supposed to be.

The screen lives in the browser. She activated her Python environment and ran:

```bash
mcp dev mcp_server.py
```

That command starts a development server and gives a local URL for the MCP Inspector, the SDK's built-in interface for testing and debugging a server. The URL is typically on port 6277. Since that port is the typical one and not a guarantee, Marta should use the address that the command actually gave her. Opening it in a browser brings up the inspector, where she can connect to her server and try its tools. The version that starts now is version 2, which needs Node.js 22.19 or later.